# A pairing session: threading a research agent

Mara and Tomás were reviewing an agent built on the Claude Messages API that ran dozens of searches per task.

**Tomás:** Our request bodies keep growing. By the late turns we upload every search result again, and the API has to validate and tokenize the lot.

**Mara:** That pattern is the one message threads target. They are a beta that keeps the conversation on the server briefly, meant for long multi-turn loops like tool loops and long chats. The requests stay small, and time to first token stays lower and steadier as the conversation grows.

**Tomás:** Does the first call need rewriting?

**Mara:** Hardly. You send what you send today, meaning the full `messages`, `system` and `tools`, and you add one field.

```json
"thread": {"type": "create"}
```

The API then stores the conversation under the `id` of the response, and Claude's reply is part of what it stores.

**Tomás:** Suppose that reply contains a `tool_use` block. Today I append the reply, append the results, and post both.

**Mara:** In a thread you post only the results. The continue request names the previous response's `id`, and its messages usually begin with a `user` message. Here that message holds the `tool_result` blocks answering the `tool_use`. In a plain chat turn it would hold whatever the person typed next.

**Tomás:** And if I leave the assistant message at the front out of habit?

**Mara:** The request returns an error, because the thread already has that message and you must never resend one it holds. Add the reply to our own transcript, and keep it out of the continue request.